**MCP elicitation and the classifier billing notice in Claude Code**

*With `denyInsteadOfPrompting` on, what happens when an MCP server asks for input? Do other dialogs get suppressed as well?*

When `permissions.denyInsteadOfPrompting` is `true` (Claude Code v2.1.319 or later), an MCP elicitation request, which is a request from an MCP server for an answer, is cancelled unless you have an `Elicitation` hook that responds to it. If a server depends on those answers during an unattended run, set up that hook beforehand.

The notice about billed classifier requests is also affected. In cases where it would have opened a dialog, Claude Code doesn't display it and instead denies the actions that depend on those classifier requests.